**Q: Most leases I review have been amended after signing. My understanding is that the lease-abstraction part of the CREparser Lease Abstraction plugin covers amendments too. Correct?**

That matches how it is described. In the Claude marketplace listing for CREparser Lease Abstraction, the lease-abstraction component is said to abstract and review "commercial real estate lease PDFs (and amendments)," so amendments fall within its stated scope. The listing says the component uses CREparser to do this work and turns the documents into key terms, rent schedules, critical dates and risk flags. It adds that every term is cited to its highlighted clause.